**Q: Linux Video SDK session won't behave. How do I narrow down the cause from the symptom?**

Use the fast decision tree in the Video SDK Linux preflight runbook, which comes with the partner-built Zoom plugin in Anthropic's knowledge-work-plugins repository. It pairs three symptoms in a Zoom Video SDK app with likely causes:

| Symptom | Likely cause |
|---|---|
| Join fails immediately | Invalid or expired token, or a session field mismatch |
| Media state is stuck | Listener binding/order issue, or a permission/device problem |
| Inconsistent behavior after an update | Wrapper/native SDK version mismatch |

For an immediate join failure, the items to inspect are the backend-generated session JWT token and the session fields `sessionName`, `userName` and role type. For stuck media, note that the runbook's lifecycle order registers event listeners at initialization, before the join.